**Q: Is there a fill-in-the-blank format for positioning statements in the marketing plugin's competitive-brief skill?**

The Positioning Statement Framework provides one. The competitive-brief skill in Anthropic's knowledge-work-plugins repository tells Claude to define, or reverse-engineer, a statement for your company and for each competitor using this template:

> For [target audience], [product/company] is the [category] that [key benefit/differentiator] because [reason to believe].

The skill's example fills in all five slots:

> For mid-market SaaS marketing teams, Acme is the campaign management platform that unifies planning and execution in one workspace because it is built on a single data model that eliminates tool fragmentation.

In that example the category is "campaign management platform," and the single data model that eliminates tool fragmentation is the reason to believe.